Marcus, a development officer, needs his program's cause-and-effect diagram in two places: a donor presentation on Friday and a staff retreat next quarter, where colleagues will want to explore each link. He was about to take a screenshot and rebuild the rest by hand.

The diagram is a theory of change that Claude drew inline in chat, a chain of boxes with clickable arrows that reveal assumptions. There are two ways to reuse it. For the presentation, Marcus hovers over the chain, which brings up options to copy it as an image for a slide. For the retreat, he asks Claude to turn the diagram into an artifact, which is the choice for something he would reopen later and click through again.